`/law-student:cold-start-interview` is the command that invokes the setup interview of the law-student plugin in Anthropic's claude-for-legal repository. The skill's description names three occasions for it: a fresh install, a user saying "set up" or "get started", and re-probing connectors. Its front matter lists two optional flags:

```yaml
argument-hint: "[--redo] [--check-integrations]"
```